**Q: Is there any way to speed Claude up in just one Slack thread?**

Yes, with fast mode in Claude Tag, added in the Claude Code 2.1.290 release on October 5, 2026. Mention Claude in Slack with `!fast` to switch that thread to fast mode, and use `!fast off` to switch back:

```
@Claude !fast
@Claude !fast off
```

Turning it on moves the thread to Opus if needed, so the model may change. While fast mode is on, Claude's replies show (fast), which tells you the thread's current state.